**The callback function in an Agent SDK hook**

The callback function is the part of a Claude Agent SDK hook that contains your code. When an agent event matches the hook, the callback receives the details of that event. It responds with an output object, and through that object it can do one of four things: allow the operation, block it, modify the input, or inject context into the conversation.